# Questions about Claude Code's startup offer to try fullscreen

**When does the dialog appear?**
The Claude Code CLI may open it at startup if you begin in the classic renderer and have no saved `tui` setting. It offers to move you to fullscreen rendering, a research preview.

**What happens if I accept?**
Claude Code relaunches exactly as the `/tui fullscreen` command does, with the same session state. The setting is saved once the relaunched session has started successfully.

**What if I decline or ignore it?**
Choosing **Not now** ends the offer on that machine. Claude Code also stops after showing the dialog on three launches, whether you answered or not.

**Can I switch after the offer is gone?**
Yes. `/tui fullscreen` inside a conversation saves the setting and relaunches, `/tui default` goes back to classic, and a bare `/tui` reports the current renderer. The switch doesn't happen in screen reader mode, or when the session has a restriction the restarted process can't receive, such as a `--tools` allowlist.

**I rewound, then ran `/tui fullscreen`, and my later messages aren't in the new session. Why?**
The relaunch carries the conversation as shown on screen. Following a `/rewind`, that is the rewound point rather than the longer transcript stored on disk. Rewinding to before your first message produces an empty conversation.

**Is the dialog the only alternative to the command?**
No. An environment variable also enables fullscreen at launch:

```bash
CLAUDE_CODE_NO_FLICKER=1 claude
```

With that variable set in your shell, `/tui default` remains available to reach the classic renderer.